**Q: Before my MCP server deletes anything, I'd like it to check with the person using the app. Can a server ask the user a question?**

It can, through elicitation. Elicitation is a Model Context Protocol (MCP) primitive exposed by clients, and it lets servers request additional information from users or ask for confirmation of an action. Confirming a deletion is the second of those uses.

Your server requests user input with the `elicitation/create` method. In protocol version `2026-07-28`, elicitation requests are delivered through the Multi Round-Trip Requests pattern, the way MCP servers request input from the client. Elicitation is on the client's side of the protocol, unlike tools, resources and prompts, which servers expose.